**Asking for 64,000 tokens from Go without handling partial output**

A Go program that wants one long Claude reply as a single message may set `MaxTokens` to 64,000 and be refused. The fix is to stream and then take one complete message from the stream. The Claude API isn't the party refusing, since it has no such rule. The Go SDK applies a non-streaming threshold of 21,333, and the Python, TypeScript, Ruby and Rust SDKs apply the same number to `max_tokens`.